Priya builds internal tools at a logistics company, and she wants an AI assistant to reach the phones her drivers carry instead of only answering questions in a chat window. She needs something that sits between an AI agent and a handset.

Android-MCP is meant for that position. Its listing in the Claude marketplace calls it a "Lightweight MCP Server for Android Operating System" and describes it as a lightweight, open-source tool that acts as a bridge between AI agents and Android devices. It runs as an MCP server, and in that role it lets agents built on language models carry out tasks on the device. The listing offers an "Add to Claude" option, which opens in a new tab, so Priya would start there.